To be safe, a junior developer on a museum audio-guide project attached four beta headers to every Claude API request. He wanted refused visitor questions retried on another model without paying again to cache the exhibit catalog, and he couldn't tell which header mattered.

One is enough. The four values that can enable fallback credit, a beta Messages API feature that discounts such retries, are alternatives. They form two families with two dates each:

| Family | Values |
| --- | --- |
| `fallback-credit-` | `fallback-credit-2026-07-01`, `fallback-credit-2026-06-01` |
| `server-side-fallback-` | `server-side-fallback-2026-07-01`, `server-side-fallback-2026-06-01` |

The chosen header has to be valid for the platform. All four qualify on the Claude API, whereas Amazon Bedrock, Amazon Bedrock (bedrock-runtime) and Claude Models on Google Cloud (Google managed) list only the first family. He can keep `fallback-credit-2026-07-01` on both the first request and the retry.